**Reference card: how six Claude models treat the earlier computer use tools**

Computer use on Claude Platform has a current request form, the computer toolset (`computer_toolset_20260801`), which takes no beta header. The earlier `computer_20251124` tool depends on the beta `computer-use-2025-11-24`. Declaring both in the same request isn't allowed, so each request commits to one form.

| Model | Where `computer_20251124` is refused | Where `computer_20251124` still works |
|---|---|---|
| Claude Opus 5.5 | Claude API and Google Cloud (400) | Amazon Bedrock |
| Claude Sonnet 5.5 | Claude API and Google Cloud (400) | Amazon Bedrock |
| Claude Opus 5.6 | Returns a 400, on Amazon Bedrock too | Nowhere |
| Claude Sonnet 5.6 | Returns a 400, on Amazon Bedrock too | Nowhere |
| Claude Fable 5.2 | Every platform but Amazon Bedrock | Amazon Bedrock |
| Claude Mythos 5.2 | Every platform but Amazon Bedrock | Amazon Bedrock |

**Notes on the rows**

- For Claude Opus 5.5 and Claude Sonnet 5.5, the toolset is the only form that the Claude API and Google Cloud accept.
- Claude Opus 5 accepts both forms. That makes it the model on which to try out the request and agent-loop changes before moving to Claude Opus 5.5.
- Claude Opus 5.6 and Claude Sonnet 5.6 answer the earlier computer use tools with a 400, so both models need the toolset.
- Claude Fable 5.2 and Claude Mythos 5.2 take the toolset wherever computer use is offered. For Claude Fable 5.2, that includes Claude Platform on AWS.

**The `computer_20250124` version**

No platform accepts `computer_20250124` for Claude Sonnet 5.5, Amazon Bedrock included. Claude Fable 5.2 and Claude Mythos 5.2 likewise reject it everywhere.